**Design note: who retains what when Claude uses the memory tool**

*Background.* The memory tool on Claude Platform lets Claude keep notes in files under `/memories` and read them in later conversations. It operates client-side: Claude asks for a file operation, and the developer's application performs it on its own infrastructure. This note records the tool's data handling status.

*Zero data retention.* The memory tool is eligible for zero data retention (ZDR), with one qualification: restrictions apply to Covered Models. The tool works with all models, but that availability is a separate fact from ZDR status. A design that depends on ZDR should check whether its chosen model is a Covered Model before treating the eligibility as unrestricted.

*HIPAA.* For HIPAA readiness, the status is Eligible. No further details or restrictions accompany that entry, in contrast to the ZDR entry and its Covered Models condition.

*Scope.* Both statuses apply to one endpoint usage: `/v1/messages` with the `memory` tool.

*The memory files themselves.* Because storage is client-side, the developer controls how long memory files are kept. Persistence between sessions comes from the application's own storage, so the retention rules for those files have to be written by the team that owns the handler. Practical measures include:

- Periodically deleting memory files that have not been accessed in a long time.
- Tracking file sizes and capping how large a file can grow.
- Adding validation that strips sensitive data before the handler writes a file.

*Summary of status.* ZDR is Eligible with restrictions for Covered Models, HIPAA is Eligible, and memory file retention belongs to the developer.